Compliance Access Key scopes are immutable after creation. Whatever you selected when you made this Claude Compliance API credential is what it keeps, so an existing key cannot gain or drop a scope. To change scopes in a Claude Enterprise organization, create a new key with the scopes you want, then delete the old one.